Pleased that his edit fixed the blank-address cases, a developer at a courier startup is about to ship the new Claude prompt after glancing at that one result. Claude Academy's Introduction to Evals course warns that a change that helps one kind of case can break another. After every prompt change, he should look at every column of the eval results in both runs, old prompt and new, and not only the column he set out to fix. Two counts matter. One is the number of unsupported answers, meaning answers the document doesn't back up, which should drop. The other is the number of correct answers that turned wrong, which should be zero. He lays the two runs side by side, with a column for each kind of case, before he ships.